**How to fix raw audio and video capture in a Zoom Meeting SDK app on Windows**

The Zoom plugin, a partner-built Claude plugin in Anthropic's `knowledge-work-plugins` repository, includes a Windows reference for the Zoom Meeting SDK. These steps follow its guidance for apps that subscribe to raw meeting data.

*If video subscription fails.* The reference gives two causes: the app is not in the meeting, or it has no recording permission.

1. Confirm that the meeting status is `MEETING_STATUS_INMEETING`.
2. Call `StartRawRecording()` first.
3. Check recording permission with `CanStartRecording()`.
4. Subscribe only after recording has started.

*If the audio file is silent.* The stated cause is wrong audio format parameters. On the audio data object, `data->GetSampleRate()` returns the sample rate in Hz and `data->GetChannelNum()` returns the number of channels. Play the file with parameters that match those values, as in the reference's example:

```cmd
ffplay -f s16le -ar 32000 -ac 1 audio.pcm
```

*When the app shuts down.* The reference's `CleanSDK()` function releases the raw data subscriptions before anything else, then destroys the services, and calls `CleanUPSDK()` last. Every pointer is checked for null before use and set to `nullptr` afterward.

```cpp
void CleanSDK() {
    // Unsubscribe from raw data
    if (videoHelper) {
        videoHelper->unSubscribe();
        videoHelper = nullptr;
    }
    
    if (audioHelper) {
        audioHelper->unSubscribe();
        audioHelper = nullptr;
    }
    
    // Destroy services
    if (authService) {
        DestroyAuthService(authService);
        authService = nullptr;
    }
    
    if (meetingService) {
        DestroyMeetingService(meetingService);
        meetingService = nullptr;
    }
    
    // Clean up SDK
    CleanUPSDK();
}
```